**Q: I've built retrievers before. What shape does the search method take in the hybrid retriever from the Bedrock course, and what happens inside it?**

In Claude Academy's "Claude with Amazon Bedrock" course, the Python `Retriever` class that combines vector and BM25 search defines the method with `k=1` and `k_rrf=60` as defaults. The lesson shows it as an outline, with comments standing in for part of the logic:

```python
def search(self, query_text, k=1, k_rrf=60):
    # Get results from all indexes
    all_results = []
    for idx, results in enumerate(all_results):
        for rank, (doc, _) in enumerate(results):
            # Track document ranks across systems
            # Apply RRF formula
            # Return merged, sorted results
```

The method gathers results from all indexes and uses `enumerate` to track each document's rank in each system. It then applies the Reciprocal Rank Fusion (RRF) formula and returns the merged, sorted results.